A Safety Case is a flagged case found by automated safety monitoring, which Anthropic runs. With Enterprise Frontier Safeguards (EFS), the beta Zero Data Retention offering for eligible organizations using Claude's most capable models, Anthropic sends each one to the organization. The organization's own team then has three jobs: receive it, investigate it, and respond to it. Reviewers at Anthropic don't do this work, since Anthropic Human Review is always off under EFS.